`@modelcontextprotocol/server-pdf` is the MCP server behind the PDF Viewer plugin (`pdf-viewer`) in Anthropic's knowledge-work-plugins GitHub repository. Its category in that plugin is "PDF viewer & annotator". The server runs locally, communicates over stdio (standard input and output), is started via `npx`, and is installed automatically.